A configuration key was renamed, and a maintainer of an open-source library wants his TypeScript Agent SDK agent to swap the old name for the new one in a settings file without rewriting the whole file.

The built-in `Edit` tool fits, because it performs exact string replacements in files. Its input type is `FileEditInput`. Three strings are required: `file_path` names the file, `old_string` is the text to find, and `new_string` is the text that replaces it. One field is optional, the boolean `replace_all`.

```typescript
type FileEditInput = {
  file_path: string;
  old_string: string;
  new_string: string;
  replace_all?: boolean;
};
```

The tool name and the type name differ: the tool is called `Edit`, while its input type is `FileEditInput`. Since the replacement is exact, `old_string` has to match the text as it stands in the file.